**Could my message sanitizer be causing a 400 from Claude?**

*Our middleware runs every stored message through a cleanup step that trims and rewrites text. Since adding it, requests that follow a tool call get rejected with something about blocks that "cannot be modified." Coincidence?*

Very likely not. If the cleanup step changes the `thinking` or `redacted_thinking` blocks in Claude's latest assistant message, the Claude API rejects the follow-up request with a 400 `invalid_request_error` whose message says those blocks "in the latest assistant message cannot be modified." When you continue after a tool call, that error means your application altered those blocks before sending them back. Exempt that assistant message from the middleware so that it goes back whole and exactly as received, then append your `tool_result`, the block that holds the tool's output.